# Briefing: what the setup interview feeds into /diligence-issue-extraction

**Subject.** The /diligence-issue-extraction skill in the corporate-legal plugin (Anthropic's claude-for-legal repository) draws on inputs gathered by the M&A module of the plugin's setup skill, cold-start-interview.

**Seed documents.** The interview asks for two things. One is the standard diligence request list, meaning the list the user sends on the buy side or expects to see on the sell side. The other is a single issues memo from a prior deal, and that deal must be closed, with nothing live. In the interview's words, these supply "Your categories, your format, your standards — not a generic template." On every future deal, /diligence-issue-extraction reuses the user's section structure, severity scheme and finding template.

**What Claude is told to take from them.** From the request list, it extracts the category structure, the materiality thresholds if they are stated, and the standard carve-outs. From the issues memo, it extracts the section structure, the severity scheme, the finding format, the depth of writing and the person the memo is addressed to.

**Materiality threshold.** This is the line that decides which contracts get full review and which get triaged. The interview's examples are all contracts, contracts above a dollar amount, or the top N by revenue. The threshold also feeds a second skill, /material-contract-schedule.

**Sell-side context.** The cold-start-interview skill describes sell-side work as anticipating the buyer's findings and managing information flow outward, rather than reviewing inbound documents. That framing shapes how diligence-issue-extraction behaves once sell-side context is set. The related questions are asked only if the attorney works sell-side at all. They cover who decides what goes into the data room, whether a disclosure memo or issues log anticipating the buyer's flags is prepared, and who on the business side (corp dev, the CFO, functional heads) helps populate the room.